A game studio wants an agent's shell commands and file edits to run on its own build machines. The engineer writing the integration by hand asks who reports the output of those commands back to the session.

For Claude Managed Agents (beta) sessions with a `self_hosted` environment, the answer is your integration. It is responsible for providing `agent_toolset` results, and the event that carries them is `user.tool_result`. This event applies only to sessions with `self_hosted` environments, so it has no role in a session with another kind of environment.

The engineer may not need to write this part at all, because the SDK helpers and the CLI provide these results automatically. Custom tools that the studio defines itself follow a separate path: the agent emits `agent.custom_tool_use`, and an allowed call is answered with `user.custom_tool_result`.